**`--transform` on lists and streams, and the `--format raw` exception**

`--transform` filters Claude API output in the `ant` CLI with a GJSON path. Run against the items of a list or a stream, a path that matches nothing is harmless to the exit status: the unmatched item prints in full and the command succeeds. Adding `--format raw` to a list command changes the outcome, because the path then runs against a response body. A miss there fails with exit code 1, just as it does for a command that returns one resource.

```bash
ant models list --transform nope --format jsonl   # items print in full
ant models list --transform nope --format raw     # exits with code 1
```